**The Paris weather request, as sent and as processed**

Stripping, the removal of earlier thinking (reasoning) blocks, is the default on Claude Haiku 4.5 and, on platforms that still serve them, Claude Sonnet 4.5, Claude Opus 4.1, Claude Opus 4 and Claude Sonnet 4. Take this request:

```text
User:      What's the weather in Paris?
Assistant: [thinking 1] [tool_use]
User:      [tool_result, cache breakpoint]
Assistant: [thinking 2] [text]
User:      [text, cache breakpoint]
```

Its final message is text rather than a tool result, so the Claude API processes this version:

```text
User:      What's the weather in Paris?
Assistant: [tool_use]
User:      [tool_result, cache breakpoint]
Assistant: [text]
User:      [text, cache breakpoint]
```

Each assistant message is left with a single block.